**Q: Once the small-business plugin ranks my applicants, who actually makes the hiring call?**

You do. The hiring-screener skill in Anthropic's small-business plugin produces an ordered candidate list backed by evidence, and it does not hire anyone. Its fair-screening reference says the owner brings context that appears on no resume and in no rubric: a reference they trust, how the role fits the crew, and what they saw in the interview. It treats that judgment as the owner's job and says it should stay that way. The value the reference claims for the skill is that the owner spends judgment on five well-evidenced candidates instead of on sorting forty PDFs at 10pm.